**Q: So Canopy has all these Zod schemas, but how does anything know which schema goes with which URL? Is there one place that connects them?**

There is. The Canopy build plan, from Anthropic's archived `riv2025-long-horizon-coding-agent-demo` repository, specifies `shared/src/endpoints.ts`, an endpoint route map that ties API routes to their request and response schemas. The file exports an object called `endpoints`, declared `as const`. Every entry names an HTTP `method`, a `path` and a `response` schema, and some add a Zod schema for the request `body` or the `query`:

```typescript
export const endpoints = {
  createProject:  { method: 'POST',   path: '/projects',              body: CreateProjectSchema,  response: ProjectSchema },
  // ...
} as const;
```

An entry such as `getProject` has neither `body` nor `query`, only a method, path and response.